`APIKey` and `UserID` write their initialisms in capitals, and `GitLab` keeps the capitals of a product name that is not an initialism. That is the casing expected of PascalCase and camelCase identifiers when someone hand-writes a new public name, parameter or option for the Anthropic SDK for Python. An initialism at the start of a camelCase name is exempt. Reviewers also skip names that override or implement an existing one, or that match the same option on another client. Other miscased words count as Important under the REVIEW.md file of anthropics/anthropic-sdk-python.